**Entry forms in a `multiagent.agents` roster**

The `multiagent.agents` roster of a coordinator in Claude Managed Agents (beta, `managed-agents-2026-04-01`) accepts three entry forms, which can be mixed in one array. A plain agent ID string adds a specialist. An object of type `agent` adds a specialist with both an ID and a version. An object of type `advisor` names a stronger model for the coordinator to consult, and a roster may hold at most one of these.

```python
agents = [
    "agent_01Res...",
    {"type": "agent", "id": "agent_01Aud...", "version": 3},
    {"type": "advisor", "model": "claude-opus-5-5"},
]
```